**Working with one resource of a Managed Agents session**

Removing a resource from a Managed Agents session in the Anthropic Python SDK (beta) sends DELETE `/v1/sessions/{session_id}/resources/{resource_id}` and gives back `BetaManagedAgentsDeleteSessionResource`; the signature is `client.beta.sessions.resources.delete(resource_id, *, session_id)`. Reading the resource uses GET on that path, yields `ResourceRetrieveResponse`, and is `retrieve(resource_id, *, session_id)`. Modifying it uses POST, yields `ResourceUpdateResponse`, and is `update(resource_id, *, session_id, **params)`. The `*` in each signature makes `session_id` keyword-only.

```python
# client: Anthropic Python SDK client
found = client.beta.sessions.resources.retrieve(resource_id, session_id=session_id)
removed = client.beta.sessions.resources.delete(resource_id, session_id=session_id)
```